**Q: I know an empty MCP allowlist shuts servers out in Claude Code. I was about to ship `"deniedMcpServers": []` as a placeholder and got nervous. Does an empty denylist do something drastic as well?**

An empty denylist is harmless. `deniedMcpServers` blocks no servers when it is unset, which is the default, and it also blocks none when it is an empty array `[]`. It takes effect only when populated, and then it blocks the servers that match its entries:

```json
{
  "deniedMcpServers": [
    { "serverUrl": "https://mcp.example.com/*" }
  ]
}
```

The difference between unset and empty matters only for `allowedMcpServers`, where `[]` allows no servers apart from those that skip the allowlist check.